Comparing scope errors from the Activity Feed, the organization endpoints and the chat endpoints of the Claude Compliance API reveals a pattern. The first accepted scope changes each time (`read:compliance_activities`, `read:compliance_org_data`, `read:compliance_user_data`), but one entry in `Needed one of:` stays the same. That constant entry is a read-only audit scope covering every read endpoint of the API, and its name is `read:org_audit`.